The developer of a help-desk reply drafter wants each customer to pay for its own Claude usage. Her first idea is a settings field where customers paste a credential for her servers to store and send.

Linked billing, in beta on the Claude API, works differently. The customer approves her OAuth app once. After that, her back end keeps sending Claude API requests under her own identity, an operator service account that she set up for the app. Each request that should be billed to a customer names that customer's user profile, a record in her Claude organization that stands for the customer. The profile's ID on the request is what tells Anthropic whom to bill. So one service account does the sending for all linked customers, and her code chooses the payer per request by looking up the profile ID for the customer whose ticket is being drafted.